**A changelog line per agent revision**

*For our release notes script, I'd like output such as a revision number plus a timestamp, one row for each revision of a Claude Managed Agents agent. What does that loop look like in the Anthropic Go SDK?*

Get an iterator from `client.Beta.Agents.Versions.ListAutoPaging`, passing the agent ID and an empty `anthropic.BetaAgentVersionListParams{}`, and then walk it:

```go
iter := client.Beta.Agents.Versions.ListAutoPaging(ctx, agent.ID, anthropic.BetaAgentVersionListParams{})
for iter.Next() {
    version := iter.Current()
    fmt.Printf("Version %d: %s\n", version.Version, version.UpdatedAt.Format(time.RFC3339))
}
if err := iter.Err(); err != nil {
    panic(err)
}
```

`iter.Next()` advances to the following entry, and `iter.Current()` returns it. Each entry exposes its number as `version.Version` and its timestamp as `version.UpdatedAt`, which is formatted here as RFC 3339. Import `fmt` and `time` from the standard library.